Hannah maintains an internal tool at a publishing house that matches ticket owners to a staff list by email. It works for some colleagues and fails for others, because their records come back with no address at all.

This is how Jira Cloud behaves. According to the Jira Cloud REST API reference in the `jira-api` skill of Anthropic's anthropics/claude-tag-plugins repository, Jira Cloud hides email addresses unless the user has made them public, so code should not rely on `emailAddress` being present. Users are identified by `accountId` everywhere in the API.

Hannah should therefore key her tool on `accountId`. The same value is what other calls expect: `GET /rest/api/3/user` takes `accountId` as its parameter, and the body that assigns an issue has this shape:

```json
{"accountId":"..."}
```

She can treat `emailAddress` as an optional extra that is sometimes missing.